Mechanics in a bike workshop talk to a hands-free voice assistant, and nobody can dictate a web address aloud. The developer has been maintaining a table that maps spoken document names to links, and it is always incomplete.

Enabling two tools together in the Messages API replaces that table. Web search finds pages, and web fetch retrieves a page's or PDF's full content. With both enabled, when a user names a specific page or document without a URL, Claude (for example `claude-opus-5-6`) searches to locate it and then fetches the result. A request like "read the README from the anthropics/anthropic-sdk-python repository" is handled this way.

Search matters here because web fetch only opens URLs that have already appeared in the conversation, and web search results count as such a place.

```json
{
  "tools": [
    {"type": "web_search_20250305", "name": "web_search"},
    {"type": "web_fetch_20250910", "name": "web_fetch"}
  ]
}
```